**Any numbers on how much time Quantium saved writing proposals and bids?**

The reported figure is up to 90%. As part of adopting Claude, Quantium, the data analytics and AI consulting company, built an AI system to help write business proposals and bid responses. Anthropic's case study on Quantium says this system cut the work time by up to 90%, so the number is a ceiling and should not be read as an average. The case study gives it as an example of how AI changed the way Quantium's team members handle complex documentation.